IDC Quanta, which connects Claude to IDC's research library, includes five search and document tools:

```
search_get_full_document
search_lookup_entities
search_search_data_products
search_search_documents
document-download_search_download_document
```

The first four share the `search` prefix. The fifth is the only tool in the connector whose name begins with `document-download`. These five appear among the 24 tools named on IDC Quanta's listing in the Claude marketplace on claude.com.